The planning agent in CodeRabbit's orchestration layer, which the company built on Claude, handles the work that comes before coding starts. It decomposes an issue into a structured plan, then validates that plan, and only afterward hands it off to coding agents. How the agent performs these steps is one of the topics covered in the on-demand webinar "Plan First, Ship Faster: How CodeRabbit Built Agent Orchestration on Claude," hosted on claude.com.